Mobile developer Fatima wrote "never run `rm`" in her project's `CLAUDE.md` and treats that line as her safeguard. It does less than she thinks. Instructions in a prompt or in `CLAUDE.md` shape what Claude tries to do, but they do not change Claude Code's permission rules, because those rules are enforced by Claude Code itself and not by the model.

To revoke access in a way Claude Code enforces, she can add a deny rule such as `Bash(rm *)`, which blocks matching calls when Claude attempts them. Granting access works through the same channels. The ways to grant or revoke access are the `/permissions` command, permission rules, a permission mode, or a PreToolUse hook. Writing "you may run this freely" in `CLAUDE.md` likewise does not override a rule that asks or denies.